An engineer inherits a pet-sitting marketplace whose matching agent is pinned to an old TypeScript dependency. In the logs, a message went out to a sitter even though Claude's turn had hit the token limit partway through the call.

The installed version of `@anthropic-ai/sdk` explains it. In releases before 0.121.0, the beta tool runner, `client.beta.messages.toolRunner`, executes a turn's tools even when the turn ended with a stop reason other than `tool_use` or `pause_turn`, such as `max_tokens`. Each turn's `stop_reason` therefore needs checking after `finalMessage()`, inside the `for await` loop over the runner:

```typescript
const message = await messageStream.finalMessage();
const hasToolUse = message.content.some((b) => b.type === "tool_use");
if (hasToolUse && message.stop_reason !== "tool_use" && message.stop_reason !== "pause_turn") {
  throw new Error(`tool input cut off by ${message.stop_reason}`);
}
```

Schema validation cannot replace this check, since truncated input can pass it. The same version number marks another change: from 0.121.0 the runner resumes `pause_turn` on its own.